Fewer "access data from other apps" prompts on macOS was the goal of one improvement in Claude Code 2.1.346. The improvement concerns searches of the user's home folder. Two locations, `~/Library/Containers` and `~/Library/Group Containers`, are now left out of those searches, because they are skipped by Claude's built-in `rg`.